**Questions and Answers for Founders Reading Anthropic's Playbook**

*Does Anthropic say that AI has changed what a founder does?*
No. The chapter "Same job, new rules" in "The Founder's Playbook: Building an AI-Native Startup" says the job remains finding a real problem, building a solution to it, and scaling that into a company that matters. What has changed is the path.

*How has the path changed?*
It has become shorter. The guide names four stages, which are Idea, MVP (minimum viable product), Launch and Scale, and claims that across them AI compresses quarters into weeks.

*What limits a startup now, in the guide's view?*
Choice does. In its words, "The bottlenecks are no longer what you can build, but what you choose to build."

*Are there examples of startups that moved quickly this way?*
The guide points readers to a story called "How three YC startups built their companies with Claude Code." YC is Y Combinator, and Claude Code is Anthropic's coding agent. The companies are HumanLayer (F24), Ambral (W25) and Vulcan Technologies (S25), and the story covers how they used Claude to bring prototypes to market fast and to scale AI-powered platforms with agentic coding workflows.

*What support does Anthropic offer startups directly?*
The Anthropic Startups Program provides three things: free API credits, the highest tier of publicly available rate limits, and invitations to exclusive founder events and workshops. It has a condition attached, since it is meant for startups working with Anthropic's VC (venture capital) partners.